Tomorrow morning a relationship manager sees a family whose account he inherited from a colleague. He doesn't know how the relationship developed, what they hold, or which topics to raise first. The Meeting Prep Agent plugin in the Claude marketplace on claude.com includes a component for this moment, called meeting-prep-agent.

It builds a briefing pack before a client or prospect meeting. The pack covers four things: relationship history from the CRM (the firm's customer relationship management system), holdings and recent activity, market context, and a suggested agenda. The history and holdings would tell him where the family stands, and the agenda would give him an order of topics to start from. The component is meant for use ahead of any client meeting, not only a first one.